**`ClientCapabilities` in MCP schema 2026-07-28**

`ClientCapabilities` is the interface in the Model Context Protocol (MCP) schema, version 2026-07-28, that describes the capabilities a client may support. It defines five fields, all optional. The set is not closed: any client can define its own additional capabilities. Two of the fields, `roots` and `sampling`, are deprecated as of protocol version 2026-07-28.

```ts
interface ClientCapabilities {
  experimental?: { [key: string]: JSONObject };
  roots?: {};
  sampling?: { context?: JSONObject; tools?: JSONObject };
  elicitation?: { form?: JSONObject; url?: JSONObject };
  extensions?: { [key: string]: JSONObject };
}
```